**Is `settings` still valid in a gateway policy?**

*Our older `gateway.yaml` has a `settings` block under each managed policy. Is that broken now, and what should a new gateway use?*

It still works. In a Claude apps gateway `managed` policy, `settings` is the earlier name of the `cli` key, which holds the policy's Claude Code settings, and the gateway accepts that spelling as an alias. For a new deployment, use `code`:

```yaml
managed:
  policies:
    - match: {}
      code:
        permissions: { deny: ["Read(./.env)"] }
      desktop: {}
```

The `code` key requires Claude Code v2.1.296 or later on the gateway server, and an earlier gateway refuses to start when it finds the key. A file that mixes `code` with `cli` or `settings` also stops the gateway at boot, so rename every block in one edit.